SSH remotes (`git@github.com:`) and Git LFS are blocked in a Claude Cowork task where `github.com` is download-only, and their errors, unlike most blocked commands, give no reason. With an SSH remote, `git` reports a closed connection whether you fetch or push. Git LFS reports an `Authorization error`. For cloning or fetching, switch from the SSH remote to the repository's `https://github.com/` URL.